**Worked example: Ray Okonkwo's payroll recap**

The plan-payroll skill in Anthropic's Small Business plugin illustrates its final recap with an owner named Ray Okonkwo, who sees four lines: cash short USD 4,200 on the 15th, three reminders sent covering USD 6,800, two likely inside the window, and a run staged for 9 people at USD 18,340 with one missing punch still open on Marcus. Each line traces back to a rule.

*Cash short USD 4,200 on the 15th.* The skill requires a one-line verdict ahead of everything else: covered, tight, or short by a named amount on a named date. A gap like Ray's means Claude must wait for an explicit "see what we can collect." Had payroll been comfortably covered, Claude would have asked about skipping collections.

*Three reminders sent.* The invoice-chase skill takes the gap amount and its date and ranks overdue invoices, drafting one reminder for each. PayPal-issued invoices are queued as PayPal sends and the others become mail drafts. Nothing leaves until the owner says send, either per reminder or for a batch the owner names.

*Two likely inside the window.* Claude is told to show what gets collected inside the forecast horizon and whether that closes the gap. A reminder that pays in 45 days does nothing for a Friday run, and Claude must say so.

*One missing punch open on Marcus.* The payroll-prep skill walks each anomaly separately. Merging them into one "looks good?" is ruled out, since each is a person's pay.

The recap's order is fixed: cash verdict, what was sent and to whom, projected position if the reminders convert, then the staged run's headcount, total hours, total gross, cash leaving the account, pay date and open flags.